Two brothers compare notes over the phone. Luis, who lives in Texas, has a Function membership and a Claude Max subscription, and he has started asking Claude about his lab results. Andrés lives abroad and wants to know whether he can do the same.

Luis uses the Function Health connector, which brings a member's Function lab results into Claude. It is intended for Function members who are interested in asking health questions in Claude, and it is available to Claude Pro, Max, and Ultra users in the United States.

Luis meets every condition: he is a Function member, he is on one of the three plans, and he is in the United States. Andrés falls outside the stated availability because of where he is. Function Health's MCP Server Documentation has more details on accessing the integration.